**Q: Our team wants to try agent skills but has no idea what the first one should be. What does Vercel suggest?**

Andrew Qu, Vercel's Chief of Software, advises picking something you do a lot. When you open Claude Code to implement a feature or run an analysis, ask whether you've done something similar before. His example is a new front-end page that needs authentication and a header from somewhere else, which works like a loose template. A skill can capture what to lay out, what to reuse, what to reference and how data fetching works in your codebase. His lower-lift option is to visit a registry like skills.sh, which he built, and find skills relevant to your stack, including Anthropic's official front-end design skill.